# Troubleshooting: the features quiz in "Claude on Google Cloud"

This entry concerns "Quiz on features of Claude" in the Claude Academy course "Claude on Google Cloud", the course on using Claude through Google Cloud's Vertex AI.

**Problem: You are unsure which Claude model the questions refer to.**
Answer for Claude Haiku 4.5. The quiz states this instruction, and Claude Haiku 4.5 is the model that the course uses. If you normally work with another Claude model, still give the answers that hold for Claude Haiku 4.5.

**Problem: You do not know what to review.**
The quiz closes the "Features of Claude" module, whose topics are extended thinking, image support, citations and prompt caching. Prompt caching has two further lessons, one on its rules and one titled "Prompt caching in action". The quiz is listed at 5 minutes.

**Problem: You looked for streaming or system prompts in the features module and did not find them.**
Those lessons sit in the module "Accessing Claude with the API". That module holds system prompts, response streaming, temperature, controlling model output and structured data, together with accessing the API, Vertex AI setup, making a request and multi-turn conversations. It ends with a quiz of its own.

**Problem: You took this quiz for the last one.**
It is quiz 6 of 9. All eight topic modules end in a quiz, and the ninth is the final assessment quiz. After the features quiz come the Model Context Protocol quiz, the agents and workflows quiz and the final assessment. The course has a completion badge as well.